**Reporting a missing file back to Claude**

If Claude asks the `read_file` tool for a path that doesn't exist, Anthropic's Python quiet-agent example (beta) still answers the call. The reply text reads "File not found:" followed by the path, and an error flag is set to true. The reply is tied to the request by the `id` of the `tool_use` block, and it travels with the step's other answers in a single user message. The structure that carries it is the `tool_result` block:

```python
results = [
    {
        "type": "tool_result",
        "tool_use_id": block.id,
        "content": "File not found: config.py",
        "is_error": True,
    }
]
messages.append({"role": "user", "content": results})
```